A marketing agency runs campaign-planning chats under its own account, then hands each saved transcript to the client to continue under theirs. Some clients still use Claude Fable 5.1, and the agency tidies old messages before the handover.

If the chats run on Claude Fable 5.2, three limits apply to thinking blocks, the reasoning content returned with a response. First, they work only in the account that produced them or in one linked to it. Second, no model released earlier reads them, Claude Fable 5.1 included. The reverse direction works: Claude Fable 5.2 reads earlier models' blocks on the Claude API and, where offered, Google Cloud Vertex AI. Third, the history-editing check, which concerns changes to earlier turns, is enforced for every account on Claude Fable 5.2.

The agency should leave earlier turns unedited and continue on `claude-fable-5-2` in the same or a linked account.